**Do I have to loosen my Strict session cookie for Sign in with Claude?**

*Our session cookie is `SameSite=Strict` and I'd really rather not change it. But my callback handler needs the stored `state`. Am I stuck?*

You can leave the main cookie alone. With Sign in with Claude, which is in beta, your back end stores three per-sign-in random values: `state`, `nonce` and the PKCE code verifier. Whatever cookie ties them to the browser has to arrive on the redirect coming back from `auth.claude.com`, and for that it needs `SameSite=Lax`. It doesn't have to be your session cookie, though. Set a separate `SameSite=Lax` cookie for the sign-in values, and your main session cookie can remain `SameSite=Strict`.